Seeing how Claude API tool use works and having the SDK handle it are different goals. For the first, write the loop yourself, since that brings you into contact with all five protocol pieces: `tool_use` blocks, `tool_result` blocks, `tool_use_id` matching, `stop_reason` checking and `is_error` signaling. For the second, let the SDK repeat the cycle of API call, tool execution and result appending. The abstraction that does so is the tool runner, found under the beta namespace, for example `client.Beta.Messages.NewToolRunner()` in Go or `client.beta.messages.tool_runner()` in Python.